**Is Claude for Outlook still in beta?**

No. Anthropic announced in its Claude changelog that Claude for Outlook is out of public beta and is now generally available. The announcement covers all paid plans, so a paid Claude subscriber does not need a particular tier to get it. Claude for Outlook is the Claude add-in that works with an Outlook inbox and calendar. General availability still comes with client requirements: the mailbox must be on Exchange Online, and Outlook on Windows and Outlook on Mac need a Microsoft 365 subscription.